Instead of writing a separate custom integration for each data source, a developer can build against one protocol. In that arrangement a server exposes the data and capabilities, and a client such as Claude connects to the server to reach them. The protocol that works this way is the Model Context Protocol (MCP), an open standard, and its two sides are called MCP servers and MCP clients.